A platform engineer has just inherited a Terraform repository. She wants to see how each place that receives her organization's traces is set up, without opening them one at a time.

The Anthropic Terraform provider, which is in public beta, answers this through the `anthropic_telemetry_destinations` data source. Each entry in its `items` list has a read-only `traces` block with the destination's trace settings. The block holds four attributes. `content_mode` (String) says what exported spans contain. `enabled` (Boolean) says whether the destination receives traces. `endpoint_url` (String) is the full URL that traces are posted to, if one is set. `max_content_bytes` (Number) caps the content in one exported span.

These attributes are read-only, so she can inspect them through the data source but cannot set them there.